Devon's MCP client for spreadsheet automation connects to dozens of servers. Some accept a web address as the client's ID and others reject it, so he keeps a hand-edited list of which is which, and it is always out of date.

The list is unnecessary. Under Model Context Protocol proposal SEP-991 (created 2025-07-07, Final, a historical record that the current specification overrides), servers announce support for Client ID Metadata Documents, the scheme in which `client_id` is an HTTPS URL pointing to the client's JSON metadata. They advertise it in their OAuth metadata:

```json
"client_id_metadata_document_supported": true
```

Devon's client can read that value for each server and use its metadata URL when support is present. When it is unavailable, the client can fall back to Dynamic Client Registration (DCR), which sends client metadata to a register endpoint, or to pre-registration.